# Questions and answers: submitting and scanning a plugin for Anthropic's directory

**What has to be true before Submit for review goes through?**
In the developer portal at claude.ai/directory/manage, the GitHub account you connected to claude.ai must be able to push to the plugin's repository. The portal verifies this before you submit, and also before you create a submission, publish the plugin, relist it, or turn on auto-publish. Any of these actions stops if push access can't be confirmed.

**Which commit gets scanned?**
Selecting **Submit for review** makes the directory scan the newest commit on the tracked branch or tag, which is the branch or tag the directory follows for new versions.

**I already validated. Is the scan only a security check?**
No. Every scan does two things: it validates the plugin against the directory's rules once more, and it runs a security scan.

**Will I learn why the security scan failed?**
The portal shows the category of the finding when the scan recorded one. **Sends data to an undisclosed destination** is an example of such a category.

**What if the scan never produces a result?**
The directory may be unable to fetch a commit, or a scan may end with no result. In either case the plugin's page states whether the directory retries by itself or whether the repository needs a fix from you.

**How do I rerun the scan after fixing something?**
Select **Check for new commits** on the plugin's page in the developer portal.